**Which permissions do I need to manage agents on Claude Models on Google Cloud (Anthropic managed)?**

Five Google Cloud IAM permissions cover agents. The three that change something come with the predefined roles `roles/claude.admin` and `roles/claude.user`:

- `agents.create` authorizes `POST /v1/agents`.
- `agents.update` authorizes `POST /v1/agents/{agent_id}`.
- `agents.archive` authorizes `POST /v1/agents/{agent_id}/archive`.

The two read-only permissions are in those roles and also in `roles/claude.viewer`:

- `agents.list` authorizes `GET /v1/agents`.
- `agents.get` authorizes `GET /v1/agents/{agent_id}` and `GET /v1/agents/{agent_id}/versions`.

A teammate who only inspects agents and their versions can therefore work with the Viewer role, while anyone who creates, edits or archives agents needs User or Admin. Grant the role on the Google Cloud project. A caller who lacks a route's permission gets an HTTP 403 error from Google Cloud.